**Q: Our team negotiates contracts as a seller some days and as a buyer on others. I assume Claude's Commercial Legal plugin applies one set of positions to both. Is that so?**

No. According to Anthropic, the Commercial Legal plugin for Claude keeps separate positions for sales-side and purchasing-side work. It reviews vendor agreements, non-disclosure agreements (NDAs), and SaaS subscriptions against the playbook that you taught it, so the standards come from your team. Beyond contract review, Commercial Legal has three further jobs: it tracks renewals, it routes escalations, and it translates its findings for business stakeholders. Like Claude's other legal plugins, it is an installable package built for one practice area.